Sales teams may need a one-pager or a proposal PDF, and event organizers may need a poster or flyer ready for printing. Those items, along with ebooks, reports, and other print-ready event collateral, are among the outputs that Claude can create through one design plugin in the Claude marketplace. That plugin is Moda, listed under the full name "Moda - Slides and Designs."